**Q: I thought a Claude API request had to choose between my own skill and one of Anthropic's. Do I need two calls to use both?**

One call is enough. A custom skill that you uploaded and an Anthropic pre-built skill can work in the same Messages request when both appear in the `skills` list of the `container` parameter. The Claude Cookbook tutorial on custom skills (October 15, 2025) does this with a brand guidelines skill and Anthropic's PowerPoint skill, passing the following to `client.beta.messages.create` in Python:

```python
container={
    "skills": [
        {"type": "custom", "skill_id": brand_skill_id, "version": "latest"},
        {"type": "anthropic", "skill_id": "pptx", "version": "latest"},
    ]
}
```

`brand_skill_id` is the ID returned at upload. That beta request also includes the `code_execution_20250825` tool and the betas `code-execution-2025-08-25`, `files-api-2025-04-14` and `skills-2025-10-02`.